Giving Claude access to Hostinger services can happen through a browser sign-in or through an API token. The browser route uses OAuth and takes place on first use. The token route means taking a value from hPanel and setting it as `HOSTINGER_API_TOKEN`. Either method authenticates Hostinger Connector, the plugin that links Claude Code to Hostinger's remote MCP server.